**Fitting templates and risk ratings to an organization**

Some situations should not be answered with a stock reply, and organizations differ in how much risk they accept and how they classify it. Anthropic's Legal Productivity Plugin addresses the second point by letting a team customize the risk assessment matrix to its risk appetite and classification scheme. It addresses the first with escalation triggers built into its response templates, which also allow variable substitution when replying to common inquiries.